**Which Claude models still take `budgetTokens`? I'm auditing a shared PHP wrapper that sends it everywhere.**

Your wrapper needs to branch by model. The fixed thinking budget in the Anthropic PHP SDK, `thinking: ['type' => 'enabled', 'budgetTokens' => N]`, has three statuses:

- **Removed** on Claude Fable and Mythos 5/5.1/5.2, Opus 4.7+ and Sonnet 5+. Sending it returns a 400.
- **Deprecated** on Claude Opus 4.6 and Sonnet 4.6.
- **Current** on models older than Claude 4.6.

For the first two groups, the replacement is adaptive thinking, where Claude decides when and how much to think:

```php
thinking: ['type' => 'adaptive'],
```

Keep the budget form only in the branch that serves pre-4.6 models.